Once a user has answered a server's elicitation questions, the answers reach the server by way of a retry. In Model Context Protocol (MCP) version 2026-07-28, the client sends the original request again with a fresh JSON-RPC `id`, so a `tools/call` with `id` 1 is retried as, for example, `id` 2. If the server's `InputRequiredResult` (the result asking for input) contained a state value such as `"opaque-string-from-the-server"`, the client returns it unchanged in the `requestState` field of `params`. The collected answers go beside it, in the field named `inputResponses`.